**Debugging checklist: three things to verify when a Java client for Claude Managed Agents misbehaves**

These checks apply to code that reads a session's events from `client.beta().sessions().events().streamStreaming(session.id())` in the Anthropic Java SDK.

**1. The beginning of the agent's reply is missing.** Look at the order of calls. If `events().send(...)` with your `BetaManagedAgentsUserMessageEventParams` runs before `streamStreaming`, anything that happened in between is not delivered, because the stream reports only events that occur once it is open. Move the send inside the try-with-resources block that holds the stream.

**2. `for (var event : stream)` does not work in your project.** Check the `anthropic-java` version in your build. Iterating the stream directly depends on Java SDK 3.3.0 or newer.

**3. The session sits waiting after a tool call.** A tool call can pause until the client confirms it, and such calls arrive as two different event kinds. A loop that handles `isAgentToolUse()` but has no `isAgentMcpToolUse()` branch never answers a paused MCP call. Inspect the comparison as well. The marker is the `ASK` enum value wrapped in an `Optional`, tested with `equals`:

```java
import com.anthropic.models.beta.sessions.events.BetaManagedAgentsAgentEvaluatedPermission;
import java.util.Optional;

var ask = Optional.of(BetaManagedAgentsAgentEvaluatedPermission.ASK);

// inside the event loop
String pausedId = null;
if (event.isAgentToolUse()) {
    var call = event.asAgentToolUse();
    if (call.evaluatedPermission().equals(ask)) pausedId = call.id();
} else if (event.isAgentMcpToolUse()) {
    var call = event.asAgentMcpToolUse();
    if (call.evaluatedPermission().equals(ask)) pausedId = call.id();
}
```

Whenever `pausedId` is set, the loop must send a tool confirmation event that allows or denies that call. Logging `call.name()` in the `asAgentToolUse()` branch shows which tool the agent asked for.